**Weekly departures and bookkeeping for a travel agency, handled by talking to Claude**

Entering a period's invoices and payments into the accounting software is one job a travel agency can hand to Claude. Others include saving a client's emails on the booking, going over the agency's numbers, and checking the week's departures and getting their documents ready. These capabilities are stated in the Claude marketplace listing for itinovo CRM, a plugin for working on the CRM itinovo.